**Four kinds of backend workflow that Claude can create in WeWeb**

Four separate tools cover the creation of backend workflows when WeWeb's no-code editor is used through Claude. An API workflow has `createApiBackendWorkflow`, and an event-trigger workflow has `createEventTriggerBackendWorkflow`. The remaining two are `createInternalBackendWorkflow` for internal workflows and `createMiddlewareBackendWorkflow` for middleware workflows. This set appears in the tool list of the WeWeb plugin on the Claude marketplace, at claude.com/marketplace/plugins/weweb.